**How old can Git's `ssh.exe` be for Claude Desktop on Windows, and how do I check?**

An OpenSSH client that isn't Microsoft's, named in the `sshClientPath` setting for Claude Desktop's SSH remote sessions, must be OpenSSH 8.5 or later. It also has to accept the options that Claude Desktop passes to it. A current Git for Windows does both. The requirement is the same for a per-user copy installed under `AppData\Local`.

To see the version, open a Command Prompt window and run the client with `-V`:

```
"C:\Program Files\Git\usr\bin\ssh.exe" -V
```

Adjust the path to wherever your client is installed.